# Gated schedule: shutting down a CloudFormation-built EFS bucket

A logistics company runs two workspaces on Enterprise Frontier Safeguards (EFS, in beta). Both send Sealed Safety Data to an Amazon S3 bucket that the company owns and created with CloudFormation. The company has decided to stop using the bucket, and accepts that both workspaces will leave EFS as a result. The schedule uses gates instead of dates, with the workspaces first and Anthropic's access last.

**Stage A: workspaces.** In the Claude Console, open each workspace's Data retention page, choose a card other than **Enterprise Frontier Safeguards**, and save. The team notes that choosing **Anthropic managed** re-enables Anthropic Human Review by default.
*Gate:* the bucket shows **Draining** under **Storage destinations**, which means that no workspace uses it now but one did.

**Stage B: draining.** The bucket and Anthropic's access stay as they are. **Draining** ends when the team deletes the storage destination. An organization on Claude Platform on AWS would stop here: its bucket stays **Draining**, so it plans to keep both the bucket and the access.
*Gate:* the delete has finished, or the Anthropic account team says to go ahead.

**Stage C: access.** The IAM roles come out with the tool that created them, which here means deleting the bucket's stack. The deploy command holds its name, either `anthropic-storage-<RoleDigest>` or, for a setup with fixed role names, `anthropic-storage-<organization ID>`. The bucket and its key survive the stack's deletion.

**Standing note after stage C.** Deploying the template again doesn't restore Anthropic's access. Anyone who wants this bucket back on a workspace contacts the Anthropic account team before selecting it.